**Worked example: following language and status events in a translated Zoom meeting**

A developer is writing a C++ application on the Zoom Meeting SDK for Windows that displays translated live transcription (automatic speech-to-text). The application should react when transcription status changes, when captions are switched on or off, when the spoken language changes, and when translation fails.

The captions guide in the Zoom plugin for Claude begins, as its Step 1, with a listener class, `ClosedCaptionControllerEventListener`, which inherits from `ZOOMSDK::IClosedCaptionControllerEvent` and overrides that interface's virtual callbacks. Four of those overrides match the developer's list:

```cpp
virtual void onLiveTranscriptionStatus(
    ZOOMSDK::SDKLiveTranscriptionStatus status
) override;

virtual void onCaptionStatusChanged(bool bEnabled) override;

virtual void onSpokenLanguageChanged(
    ZOOMSDK::ILiveTranscriptionLanguage* spokenLanguage
) override;

virtual void onLiveTranscriptionMsgError(
    ZOOMSDK::ILiveTranscriptionLanguage* spokenLanguage,
    ZOOMSDK::ILiveTranscriptionLanguage* transcriptLanguage
) override;
```

The first is called on a change in live transcription status and carries an `SDKLiveTranscriptionStatus` value. The second reports a change in the caption enable status through `bEnabled`. The third is called when the spoken language changes. The fourth is called when a translation error occurs and supplies two language objects, `spokenLanguage` and `transcriptLanguage`.

To pass text on to the rest of the application, the developer uses the constructor. It accepts `onTranscription` and `onCaption`, each a `std::function<void(const std::wstring&, unsigned int)>` with a default of `nullptr`. Since this application is concerned with transcription, the developer supplies `onTranscription` and leaves `onCaption` at its default. For converting a `std::wstring` to a `std::string`, the example class declares a private helper named `wstringToUtf8`.